"Adapt a standard textbook page to every reading level" is an example task for Claude Cowork. In it, Claude Opus 5.5 reads a single source page in detail and returns a finished file for each audience that needs one. The worked case starts from one textbook spread and ends with a slide deck plus reading handouts at three levels.